Sam saw a colleague's screen and noticed that the Claude Code panel in VS Code looked different from his own. He found the relevant switch, flipped it, and saw no change at all, so he assumed his installation was out of date.

The different appearance comes from the `claudeCode.newLook` setting, which Claude Code 2.1.333 (November 30, 2026) added in VS Code as a way to try a new look for the panel. The setting applies after a reload, which explains why nothing changed for Sam right away.

He has two steps: turn on `claudeCode.newLook` in his VS Code settings, then reload. The panel takes on the new look once the reload is done, provided he has version 2.1.333 or later.